A group in a Claude organization can be updated in two ways that the compliance activity feed tracks: an RBAC admin edits it, or SCIM provisioning updates it. To find these updates, query `GET /v1/compliance/activities` in the Claude Compliance API and read `group_id`, which gives the updated group's tagged ID. Whichever path made the update, the entry's `type` is `group_updated`.